**Logging meeting notes and refused requests for Claude Meetings**

Whether notes reached their distribution after a meeting or failed to, the Claude Compliance API uses one type, `meeting_notes_distributed`. Those notes come from the Claude Meetings assistant, a separate participant that attends for a member and saves what it writes to a Claude project. A refused attempt to start or stop it is `meeting_assistant_access_failed`. Being launched for a meeting is `meeting_assistant_started`, while being halted by either a member or the service is `meeting_assistant_stopped`. Each is an `activity_types[]` value on `GET /v1/compliance/activities`.